A freelancer has opened the Visual Studio Installer to set up for a Zoom-based video project and is looking at a page of checkboxes. His client may later want a C# front end, so he wants to tick the right ones now.

For Zoom Video SDK for Windows development, the Zoom plugin's `video-sdk/windows` skill says to install workloads through the Visual Studio Installer. The first is "Desktop development with C++", with the MSVC v142 or v143 compiler and the Windows 10/11 SDK; C++ CMake tools are optional. For C# applications, the skill adds a second workload, ".NET desktop development", with the .NET Framework 4.8 targeting pack and C++/CLI support. The SDK is a C++ library whose C# integration is a C++/CLI wrapper. Given his client's plans, the freelancer installs both workloads.